If a shell command in a Claude Cowork task can't contact a host, or can download from it but not upload to it, the explanation often lies in where the command runs. For tasks running on your computer, Claude places its shell commands inside a virtual machine (VM). Your network settings define which hosts are open to that VM, and a few of the open hosts accept only downloads while a task is running.